`addEventListener` and `removeEventListener` are the Zoom Apps SDK (`@zoom/appssdk`) methods that register and remove event listeners. Each takes two arguments: the event name as a string, then a handler function. The API reference in the Zoom plugin's `zoom-apps-sdk` skill (GitHub repository anthropics/knowledge-work-plugins) illustrates both with the `onMeeting` event:

```javascript
zoomSdk.addEventListener('onMeeting', (event) => { ... });
zoomSdk.removeEventListener('onMeeting', handler);
```

For the complete event reference, it points to the file `events.md`.